Deciding whether a task belongs in Cowork or in Chat, and understanding what connectors, skills and plugins are, are questions a new Cowork user faces early. Anthropic's Customer Success Team covers both, with the three terms "explained simply," under the heading "Cowork basics" in its webinar "Building your first workflow with Cowork."